**Decision Guide: Claude Chat, Claude Cowork or Claude for Microsoft 365**

Three Claude products are meant for all legal staff, according to Anthropic's guide for the legal industry. The shape of the task decides which one to open.

**Does the work fit inside a single conversation?** Use Claude Chat, the app at Claude.ai for browser, desktop and mobile. A question to the model, a research summary or an inline draft all qualify. An associate might summarize a deposition transcript there, or pressure-test an argument before pulling it into a brief. One limit applies: every conversation is a separate session, which makes Chat a fit for one-off tasks rather than for a matter that continues. It is often the first place a new user begins.

**Does the work span multiple files, multiple apps or multiple steps?** Anthropic recommends Claude Cowork, the desktop application in which Claude works across local files and connected apps. The guide's examples are reviewing every contract in a data room, comparing third-party paper against the firm's playbook, and drafting a privacy impact assessment (PIA) from a folder of prior assessments.

**Is the work drafting, redlining or comparison in place?** Choose Claude for Microsoft 365, which is best for those jobs across the Microsoft 365 suite. Context carries from one app to the next, so a redline drafted in Word can become a client update with nothing rebuilt.

The guide's sample prompts show the difference:

- Chat: "Summarize this deposition transcript and flag inconsistencies."
- Cowork: "Review the data room contracts in Box, flag material issues, and produce a diligence summary."
- Microsoft 365: "Redline this MSA against our playbook and produce a deviation summary."